`CMA_SECRET_STORE__TYPE` and the settings-file key `secret_store.type` are two names for one setting of a self-hosted Claude Managed Agents server. It picks the external secret manager that holds vault credentials. The server accepts `aws_secrets_manager`, `gcp_secret_manager`, `azure_key_vault` or `hashicorp_vault`. No default value exists, so a server that leaves the setting out uses no secret manager at all, and its vault credentials stay in the database. Setting a type also makes `secret_store.prefix` required.